**The 64-domain cap and where web restrictions are set**

A list of more than 64 domains does not fit in Claude Managed Agents, which uses the beta header `managed-agents-2026-04-01`. That cap applies to each `allowed_domains` or `blocked_domains` list on the agent toolset, which is where a managed agent's `web_search` and `web_fetch` restrictions live. Someone calling the Messages API puts the restriction elsewhere: directly on the web tool definition inside the request. The field names match across both products, and the location is what changes.